# Limits that moved in Claude Code 2.1.288 and 2.1.290: a comparison

Claude Code is Anthropic's agentic coding tool for the terminal and IDE. Two of its releases, 2.1.288 and 2.1.290, changed several numeric limits and thresholds.

| Limit | Before | After | Release |
|---|---|---|---|
| WebSearch budget in an interactive session | Ended after 200 calls | Refills over time at 100 calls per hour | 2.1.290 |
| Claude Tag channel instructions | Counted in bytes | 8,192 characters | 2.1.290 |
| Claude apps gateway's minimum supported PostgreSQL | 14 | 11 | 2.1.290 |
| Number of `/code-review` findings | The usual limit | More or fewer, with `--max-findings` | 2.1.288 |

The WebSearch refill rate is adjustable. `CLAUDE_CODE_WEB_SEARCH_REFILLS_PER_HOUR` sets the rate, and 0 turns it off.

Claude Tag, which people use by mentioning Claude in Slack, switched from bytes to characters so that non-English text gets the same room. A character count was added beside Save on the Configure page.

For reviews, the flag takes a number or `all`, and the choice is reused until `default` is passed:

```
/code-review --max-findings all
/code-review --max-findings default
```

Release 2.1.290 also widened what `/code-review` reports at medium effort. On models without tuned review settings, including Opus 5.5 and Sonnet 5.5, it began to include cleanup and CLAUDE.md conventions findings.

One limit changed in scope rather than size. Release 2.1.288 made the background command time limit apply only in unattended sessions, meaning `-p`, Agent SDK, CI and cloud. Terminal, desktop app and VS Code sessions were left with no limit.